**The `ce-plugins-2026-09-01` beta and scan reason spelling**

`ce-plugins-2026-09-01` is a beta value that a request to the Claude Enterprise Plugins API can send. It changes how `content_scan.reason`, the main concern from a plugin's content scan, is spelled for `warn` and `fail` assessments: hyphens replace underscores. For example, the value `credential_exposure` arrives as `credential-exposure`, and `hidden_code_execution` arrives as `hidden-code-execution`, in responses to requests that send this beta.